Searching old notes with `grep`, finding them with `glob`, opening them with `read`, and changing them with `write`, `edit` or `bash` is all that memory handling involves for an agent in Claude Managed Agents. There is no separate toolset for memory. These ordinary file tools suffice because a memory store, the public beta collection of text documents that outlasts a session, shows up inside the session container as a directory located at `/mnt/memory/<store-name>/`.